**Q: Someone told me Claude grew a tomato plant on its own for a few months. Is that a real thing?**

It matches a session at Code with Claude titled "Claude and Sol the Trophy Tomato." According to the session's description, Claude kept a tomato plant alive for 100 days with zero human intervention, which is a little over three months. Both parts of the claim, the 100-day duration and the absence of human help, come from that description. The phrase it uses is "kept a tomato plant alive," so the stated achievement is the plant's survival across the full run, with Claude doing the tending and no person stepping in.